To confirm that a repaired customer-managed encryption key works on Claude Platform, rerun the checks yourself: call `POST /v1/organizations/external_keys/{external_key_id}/validate`, then send a Messages API request in each workspace that uses the key. The recovery webhook might never come. Ongoing monitoring needs similar backup, in the form of regular catch-up on missed events and alerts on `cmek_key_disabled`, `cmek_key_network_blocked` and `cmek_key_unreachable`. Those measures supplement the beta organization webhook events `external_key.failed` and `external_key.recovered`.